**How Claude specifies a region to magnify in the Cookbook zoom pattern**

A rectangle to magnify is described by four integers for its left, top, right and bottom edges. In the Claude Cookbook zoom-tool notebook, these are absolute pixel positions in the image as Claude sees it. The right edge has to exceed the left, and the bottom edge has to exceed the top, so a valid request satisfies `x2 > x1` and `y2 > y1`. A fifth, optional integer picks the image, and the function returns a list. In Python, the tool is declared as `zoom(x1: int, y1: int, x2: int, y2: int, image_index: int = 0) -> list`.